A manual tester at a ticketing company writes checks by hand, records who passed what, and spends afternoons poking at new features without a script. He assumes that tools for AI coding agents serve only people with automated suites.

The TestDino MCP server, the service that links an AI agent to TestDino test data, handles his kind of work too. For manual testing, he can create and update manual test cases, suites and runs, including per-case results. For releases, he can list, inspect, create and update releases or milestones. For unscripted afternoons, he can create and track exploratory testing sessions. The TestDino Plugins README shows prompts in this area:

```text
Create a manual test case in TestDino for checkout
Mark TC-156 as passed in RUN-12
List releases in TestDino for project xyz
```